**How to use the Explanatory Output Style plugin**

These steps describe setting up Explanatory Output Style, a Claude marketplace plugin that adds teaching notes to Claude's coding responses, and recognizing its output.

1. **Install the plugin.** Installation is the only setup step that its marketplace listing gives.

2. **Start a new session.** The plugin works as a session hook, meaning a component triggered by a session event. Its SessionStart hook runs when a session starts, so the plugin activates automatically on each new session after installation.

3. **Work on your coding tasks.** With the plugin enabled, the listing says, Claude provides 2-3 key educational points about your codebase as it writes code. The aim is that you learn about the codebase while the tasks get completed.

4. **Look for the insight box.** The educational points appear in a distinctive box. Its first line carries a star, the word "Insight" and a horizontal line. The points about the code follow, and a second horizontal line closes the box:

```
★ Insight ─────────────────────────────────────
[2-3 key educational points about the code]
─────────────────────────────────────────────────
```

The bracketed middle line is a placeholder that marks where the two or three points go.

**Account for the extra tokens.** The plugin increases token usage, because the instructional output is added on top of the rest of the response. Since the hook fires at the start of each new session, that added output should be expected in new sessions generally while the plugin is enabled.